**Choosing between a deck and an artboard in Claude**

Someone in a Claude Team or Enterprise organization who needs a presentation, and wants to restyle it with a design system or take it into PowerPoint, should start an artifact from the Slides template. A person sketching app screens, a flow or a graphic, who wants artboards to adjust by hand, should pick the Design template. Templates are the starting points offered when an artifact is created.